"Model cards", at https://platform.claude.com/docs/en/resources/overview, is the Claude Platform documentation page that links to 23 documents with detailed documentation for Claude models. Despite the page title, 21 of them are system cards and just 2 are model cards, those for Claude 2 and Claude 3. The documents are hosted on www.anthropic.com, apart from one PDF, the Claude Haiku 3.5 and Sonnet 3.5 System Card, which is on www-cdn.anthropic.com.